**Pulling a run straight from SRA with the nextflow-development skill: prefetch first, then fasterq-dump, right?**

Right. The GEO/SRA data acquisition reference in the bio-research plugin's nextflow-development skill runs the two SRA tools in that order. This is its fallback for when FASTQ downloads from ENA fail. Using the run accession SRR6357070 as the example, the commands are:

```bash
conda run -n sra_tools prefetch SRR6357070
conda run -n sra_tools fasterq-dump SRR6357070 -O ./fastq
```

Both commands take the same accession, and `fasterq-dump` is given `-O ./fastq` as its output location. They run inside a conda environment called `sra_tools`, which has to exist beforehand. The reference creates it with `conda create -n sra_tools -c bioconda sra-tools`.